**I thought 409 on a Compliance API project delete always meant "detach the chats first." My project is in the new projects experience, so why am I seeing it?**

The attached-chats 409 is the rule for classic projects. In the new projects experience, Delete project returns 409 Conflict when the project has a session that blocks the delete. One example is the session of a thread that is connected to the project owner's computer. When this happens, the call deletes nothing at all, so the refused request has not removed any sessions. That differs from a 429 or a 503 with no error code, which can follow a partial delete. These endpoints are available to Claude Enterprise organizations only.